An app for iOS 27, macOS 27, visionOS 27 or watchOS 27 (all in beta) can talk to Claude through Apple's Foundation Models framework, but that route does not reach every part of the Claude API. One part it misses is the Files API, which Apple's provider protocol does not represent. A design that relies on the Files API therefore cannot be built on Claude for Foundation Models alone, the beta Swift package behind this integration.